A climbing gym's route-booking assistant needs a Claude Managed Agents agent, and its developer also wants to add a colleague to the existing workspace, all in one `terraform apply`. Those are two kinds of resource, and on the Claude API each takes its own credential. The beta `anthropics/anthropic` Terraform provider handles this with two `anthropic` blocks, provided the workspace already exists:

```hcl
variable "organization_id" {
  type = string
}

provider "anthropic" {
  organization_id = var.organization_id
}

provider "anthropic" {
  alias           = "admin"
  organization_id = var.organization_id
  profile         = "admin"
}
```

The aliased block's `profile` names the organization-level `ant` CLI profile, here the one created by an `org:admin` login. Organization resources and data sources select that block with `provider = anthropic.admin`. The block without an alias serves the agent, and at a terminal it uses whichever profile is active, so the developer must keep the workspace login active rather than `admin`.